**Q: Writing a script to detect the proxy container across our Claude Enterprise MCP tunnel installs. One image name enough?**

Not if your installs span versions, because the proxy image was named differently in each:

| Version | Proxy image |
| --- | --- |
| Research preview, Helm chart 2 | `mcp-proxy` |
| Current release | `tunnel-gateway` |

Match both names. Leave `tunnel-client` out of the proxy match: it is the current release's second image, and chart 2 has no tunnel client image at all. `3.0.0-alpha` releases of the chart are an exception, since they use different values and image names. For those, contact your Anthropic account team for the steps before you create a token or upgrade.